The retry setting on a Claude SDK client is named `max_retries`, with per-language spellings: `maxRetries` in TypeScript and PHP, `.maxRetries()` in Java, `MaxRetries` in C#, and `option.WithMaxRetries()` in Go. Giving it the value `0` on the client that uploads to the Claude Plugins API results in one request for each call, where the default can send an upload up to three times. The `ant` CLI offers no option to turn its retries off.